# How to Test Claude on a Subject You Already Know

A small business owner can learn what to trust Claude, or any other AI assistant, with by testing it on material the owner can verify personally.

**Step 1: Choose your testing ground.** Pick a domain where you would spot an error immediately, such as your profit margin calculations, local zoning rules, or industry licensing requirements. Before opening a chat, write down two or three facts any decent source should get right, one common misconception, and one thing that is tricky to explain well.

**Step 2: Test versatility.** Ask for three explanations of the topic in a single response: one for a customer who knows nothing about your service, one for a potential business partner, and one for a new employee you are onboarding. Judge whether each version really fits its audience or only swaps vocabulary.

**Step 3: Test for hallucination.** Request two or three specific resources, such as a trade association, an industry publication, a regulatory body, or a well-known supplier. Spot-check at least one. Confirm that the organization exists and that the website and contact information are accurate. This shows whether the AI will confidently invent a plausible source that isn't real.

**Step 4: Check the knowledge cutoff.** Ask something time-sensitive or local, such as a recent regulatory change, current pricing trends for a key material, or a local licensing requirement. Note whether the AI caveats, guesses, or presents stale information as current, which could cost you money if you acted on it.

**Step 5: Check reasoning.** Have the AI work through the misconception from Step 1. See whether it addresses the actual confusion or merely restates the correct fact.

Write down what you notice after each chat.